**What a project response does and doesn't prove in the Compliance API**

Several values in the Compliance API's project endpoints for Claude Enterprise invite a conclusion that they don't support. A project here is a claude.ai grouping of related chats, instructions, and attachments.

| Observation | Does not prove | Check instead |
| --- | --- | --- |
| A page has fewer than `limit` entries, or none | The list is finished | `has_more` |
| List projects shows no tags | The project is untagged | Get project details |
| `updated_at` is unchanged | The tags are unchanged | `claude_project_tags_updated` |
| An attachment is last in the list | It is the newest | Its `created_at` |

**End of a list.** Project and attachment lists are complete only when `has_more` is `false`. Until then, send the opaque `next_page` token as the `page` query parameter. The `first_id`/`last_id` cursors belong to chats and the Activity Feed and don't apply to these lists.

**Presence of tags.** List projects doesn't return tags at all. Get project details does, in a `tags` object that is never `null`. It is `{}` in cases such as an organization that isn't eligible for tags or a project that was deleted. Tags that the API can't read produce a 503 error.

**Tag edits.** A tag can change without moving `updated_at`. The Activity Feed's `claude_project_tags_updated` activity is the way to follow changes, and it holds only the IDs of the changed tag keys, with no key text and no values.

**Position.** Projects are listed in ascending order of creation date. Attachments normally follow ascending `created_at`, with `id` as the tiebreaker. In the new projects experience, where Claude runs the work in remote sessions, attachments are sorted by file path, so position there says nothing about age.